Two tool identifiers, `ct_log_activity_df0b4e00` and `ct_log_activity_write_c959ec6c`, appear together under the Tools heading of one plugin page in the Claude marketplace on claude.com. Both begin with the prefix `ct_log_activity`, and the second adds `write` before its suffix. They are the only tools named on the listing for Tray.ai, the plugin for building and automating workflows.